**Q: I'm new to this and about to try the Zoom Meeting SDK for Web. Am I right that I need to sign in to the Zoom Marketplace and get credentials before anything will work?**

That's right. The Meeting SDK web reference in the partner-built Zoom plugin for Claude lists three prerequisites for the Zoom Meeting SDK for Web. The first is Meeting SDK credentials from the Zoom Marketplace at marketplace.zoom.us, which requires sign-in. The second is an SDK Key and Secret. The third is a modern browser, and the reference names Chrome, Firefox, Safari and Edge. Collect the Marketplace credentials, including the Key and Secret, before you begin the integration.